When deciding how much to invest in securing an AI agent, the amount should match the agent's exposure, meaning the potential damage if something goes wrong. Anthropic's guide "Zero Trust for AI Agents" calls that exposure the blast radius. It pairs this advice with an assumption that applies to every agent, namely that its blast radius will eventually be put to the test. Holding that assumption is what the guide means by the "design for breach" posture.